**Q: I have ten ticket types for an insurance support queue. How should I describe them to Claude so it can sort tickets into them?**

Write them as XML. The Claude Cookbook guide "Classification with Claude" (published May 19, 2024) builds an insurance support ticket classifier in Python and encodes all 10 category definitions this way. Each category is a `<category>` element with two children: a `<label>` holding the name, and a `<content>` element describing the kinds of tickets that belong there. Here is one of the ten:

```xml
<category>
<label>Billing Disputes</label>
<content> Complaints about unexpected or incorrect charges Requests for refunds or premium adjustments Inquiries about late fees or collection notices
</content>
</category>
```

The other nine, including Billing Inquiries, Claims Assistance and General Inquiries, follow the same shape. The guide chooses XML because it makes the information easier for Claude to interpret.